CREparser Lease Abstraction is a connector listed in the Claude marketplace, where an "Add to Claude" link lets a user add it to Claude. It produces lease abstracts, which are summaries of a lease's terms. The listing's tagline reads "Lease abstracts with every term linked to its highlighted clause", so each term in the summary points back to the clause it was drawn from.